**Viewing debug output or signing out in Claude Code for VS Code**

Two housekeeping tasks have dedicated commands in the Claude Code extension for VS Code. When you want to read the extension's debug logs, the command to run is Show Logs. When you want to sign out of the Anthropic account that the extension is using, run Logout. No shortcut keys are assigned to either of these commands.